Hooks in Claude Code can't be hot-swapped, and for that reason a change to a plugin's settings needs a restart before it applies. After manually editing the file, for example with `vim .claude/my-plugin.local.md`, the user leaves and relaunches Claude Code:

```bash
exit  # Exit Claude Code
claude  # Restart
```

Both the manual-editing option and the restart requirement for `.claude/<plugin-name>.local.md` files are stated in the examples of the plugin-settings skill, part of the plugin-dev toolkit.